While debugging a logistics assistant, Noor finds a file in her team's Claude Platform inventory that nobody recognizes. She wants to learn where it came from, and searching the application logs by timestamp has turned up nothing.

She can read the file's own record. Metadata returned by List Files (`GET /v1/files`), in the Claude API's beta Files API, has an optional `scope` field of type `BetaFileScope`, which indicates the context in which the file was created. Inside it, `type` is `"session"` and `id` holds the ID of the scoping resource, such as the session ID.

```json
{
  "scope": {
    "id": "id",
    "type": "session"
  }
}
```

`scope` can be absent or null, so not every record names a context. When it is present, Noor can pass its `id` as the `scope_id` query parameter to list the other files in that scope.